A property management company keeps its lease-checking agent in a file that the team applies with `ant apply`. The developers want that agent to read hundreds of leases in parallel, but every example they have seen sets this up in Python or TypeScript code.

Claude Managed Agents (beta) covers this with dynamic workflows, in which the agent writes a workflow and starts a run of many agents that share the work. The setting is the agent's `multiagent` block. In an `ant apply` agent file, that block belongs in the YAML frontmatter, with the same content that an SDK call to create the agent would send:

```yaml
---
multiagent:
  type: multiagent_20261001
  workflows:
    type: enabled
---
```

Workflows default to enabled on the `multiagent_20261001` type, but writing the member out is recommended.